# Pull Request Description: Narrow the Research Agent's Web Access and Add Memory

**What this changes.** Our Claude Managed Agents agent runs in a self-hosted sandbox. This PR adopts three changes from the August 19, 2026 release.

**1. Site limits.** Tools in `agent_toolset_20260401` are configured through its `configs` array, one entry per tool. That release added `allowed_domains` and `blocked_domains` to the `web_search` and `web_fetch` entries, so an agent could be kept to, or away from, named sites. The new entries are:

```json
[
  { "name": "web_search", "allowed_domains": ["example.com"] },
  { "name": "web_fetch", "allowed_domains": ["example.com"] }
]
```

Two tool-specific options arrived as well and are unused here: `max_content_tokens` on `web_fetch` and `user_location` on `web_search`.

**2. Entries left alone.** The diff does not touch our other `configs` entries. They pass only `name`, `enabled`, and `permission_policy`, and such requests continued to work after the release. An entry was identified by `name`, and `type` was optional, which is why the JSON above omits it. Reviewers reading our typed SDK code will notice that `configs` entries became per-tool types there.

**3. Memory.** Sessions in self-hosted sandboxes gained the ability to attach memory stores on the same date. Our worker is built on the Go SDK, one of the three with support (Python and TypeScript were the others). The worker downloaded each attached store to that store's `mount_path` inside the sandbox and synced whatever the agent changed back to the store.

**How to verify.** Open a test session in the Claude Console session viewer, redesigned that day. Its Inspector panel lists mounted resources and per-tool statistics, along with session details and cost, raw events, and per-thread activity. Use the timeline minimap and the transcript, which is grouped by model request, to find the web calls.